# From a problem statement to a PRD in Claude Cowork

A product requirements document, or PRD, describes a product problem and what a team intends to build to address it. Claude Cowork can take a product manager's problem statement and produce a structured PRD in which the open questions are flagged. It does this from the product manager's own files.

Those files live in a working folder, a single folder on the user's machine that Cowork is pointed at. For PRD work, the folder holds the organization's PRD template and a recent PRD whose depth the user likes. Research notes on the problem are an optional addition. One such folder, named `Product / prds`, contains `prd-template.docx`, `PRD-bulk-export.docx` and `saved-views-research-notes.md`. Cowork reads from the folder and writes the finished PRD back into it.

Much of what a PRD needs is still in the product manager's head when the work starts, so the process begins with an interview. A prompt that includes "Interview me first" replaces the blank page with a guided conversation. Cowork draws out the problem, the users who hit it, the constraints and the success metrics, and it writes none of the spec until it has done so.

The same pattern is available as a packaged skill. `/write-spec`, one of several spec-writing skills that ship in the Product Management plugin for Claude Cowork, interviews the product manager about a problem statement and then drafts a PRD organized into sections.